**Q: I found a saved plan file from the chief of staff example. I figured it was a log of what the agent already did. Is it?**

It records a proposal, and the file says so. Plan mode in the Claude Agent SDK (`permission_mode="plan"`) produces a plan without performing actions. The Python helper `save_plan_to_file` in the Claude Cookbook chief of staff notebook (September 2025) ends every file with the note "This plan was generated in plan mode and has not been executed." The file opens with a title, followed by Created, Prompt, Model and Plan Source metadata. Plan Source says where the plan was extracted from, such as "message stream".

```markdown
# {title}

**Created:** {date and time}
**Prompt:** {prompt_summary}
**Model:** {model_name}
**Plan Source:** {plan_source}

---

{plan_content}

---

*This plan was generated in plan mode and has not been executed.*
```